**Message threads in the TypeScript google-cloud-sdk package: which version?**

Version 1.1.0, released on 2026-10-22. That release of the google-cloud-sdk package in Anthropic's TypeScript SDK (anthropics/anthropic-sdk-typescript) added API support for message threads. It came one day after version 1.0.0 (2026-10-21), which added support for API version 2026-10-21 and was marked as a breaking change. If you are on a 0.x release of the package and want message threads, moving up to 1.1.0 also takes you past that breaking change in 1.0.0.